**Self-test: predict the Claude Tag API's response**

These exercises cover Bundle credentials in the Claude Tag API, a beta for Claude Enterprise organizations only. The first uses the Python SDK.

```python
from pathlib import Path
import anthropic

client = anthropic.Anthropic()

credential = client.beta.organization.claude_tag.bundles.credentials.create(
    "capp_011CZkZjLP1cWxj5EtMmdgbq",
    display_name="Inventory service",
    allowed_hosts=["inventory.example.com"],
    auth={
        "type": "oauth2_jwt_bearer",
        "private_key": Path("private-key.pem").read_text(),
        "token_endpoint": "https://login.example.com/oauth2/token",
        "issuer": "inventory-client",
        "audience": "https://login.example.com",
        "jwt_lifetime_seconds": 7200,
    },
)
```

**1. Does this call succeed?** No. `jwt_lifetime_seconds` must fall within 1–3,600.

**2. Which error code comes back?** None. Breaking any per-field limit on a credential, from `display_name` to `scope`, produces a `400` with no error code.

**3. With the lifetime fixed, a 5,000-byte `scope` is added. Is it accepted?** No. `scope`, `subject`, `audience`, `issuer` and `token_endpoint` each allow 4,096 bytes.

**4. Is a 70,000-byte file accepted as `private_key`?** No. That field is limited to 65,536 bytes, as is `key` on a `gcp_service_account_key` credential.

**5. Which passes its limit: nine `path_prefixes`, an empty `allowed_hosts`, or a 200-character `display_name`?** Only the name, whose limit is 255 characters. `path_prefixes` takes 8 entries of up to 128 bytes each, and `allowed_hosts` takes 1–100.

**6. The credential is finally created. Can the API always rotate its key later?** No. A change in claude.ai can make it read-only, and the API can't rotate the secret of a read-only credential, even one that it added.